**Does the Morningstar and PitchBook tie-in with Claude cover private markets as well as public ones?**

It does, according to a partner statement on Anthropic's Claude for financial services page. That statement says Morningstar and PitchBook bring "decades of independent, analyst-backed intelligence to Claude," and describes the joint aim as building an intelligence layer that powers smarter decisions across public and private markets. The reasoning offered is that investors need AI they can trust and that trust starts with the underlying data. With this intelligence in Claude, the partner says, users get better answers and not only faster ones.